**Passing an API key when streaming a Managed Agents session**

An API key is what authenticates the example request that streams a Managed Agents session's events on the Claude API at `api.anthropic.com`. The key travels as a bearer token. Claude Platform on AWS and Google Cloud (Anthropic managed) use other credentials in their examples for this beta endpoint, `GET /v1/sessions/{session_id}/events/stream`. For the Claude API, the header to send is `Authorization: Bearer $ANTHROPIC_API_KEY`.